A developer looking for a `webinar_uuid` field when handling a Zoom webinar stream is looking for the wrong name, because the payload keeps `meeting_uuid`. Supporting webinars in Zoom Realtime Media Streams (RTMS) matches the meetings setup apart from a different webhook event and the need to add webinar scopes and event subscriptions. The zoom-rtms skill in the partner-built Zoom plugin of anthropics/knowledge-work-plugins makes these points and gives the event name as `webinar.rtms_started`.